**New to this. In plain terms, what jobs do `audience` and `claims.tid` each do in a Microsoft Entra federation rule for the Claude API?**

A federation rule decides which Entra tokens Anthropic will exchange for an access token. Setting `audience` to the exact `aud` value from your decoded token makes the rule reject tokens issued for other applications.

The `claims.tid` match checks the tenant ID. Your issuer URL already pins the tenant, so `tid` is defense in depth: it guards against configuration drift if someone later edits the issuer record.

Neither one tells Anthropic which workload is calling, even in combination, since every identity in the tenant can request a token for the registered audience. For that, add `claims.oid` with the managed identity's full object ID.